**The Datasite Plugin for Claude: An Overview**

Datasite is a plugin listed in the Claude marketplace. Its job is to link Claude with a user's Datasite virtual data room, so that the data room for a merger or acquisition (an M&A deal) can be managed from within Claude. The listing sums this up in one line: "Manage your M&A data room from Claude."

The marketplace listing describes the Datasite virtual data room as a secure workspace, and states that thousands of M&A deals are facilitated there annually. That figure is the listing's own claim, and it refers to the data room itself, which the plugin connects to.

Once Claude is connected, a user works with the data room by writing requests in natural language. Five kinds of work are named. A user can set up folder structures, invite users, and search documents. A user can also track buyer Q&A, meaning the questions and answers exchanged with buyers, and audit the readiness of the data room.

The listing identifies three intended audiences: advisors, bankers and corporate development teams. For these groups it makes two short promises, "No workflow interruptions" and "No security trade-offs," and it says the plugin is backed by the enterprise security and permissioning that every transaction demands. These statements about workflow and security are claims made in the Datasite listing.